An engineer building a QA bot for a desktop photo editor usually writes class handlers as arrow-function properties, and plans to do the same when letting Claude see the test machine's screen. In the beta computer toolset of the Claude TypeScript SDK, tools must be written as methods, not arrow-function fields. A driver, the subclass of `BetaAbstractComputerToolset20260801` that operates the desktop, defines each tool as a `protected override async` method taking a `BetaToolsetCallContext` and a typed input.

```typescript
protected override async screenshot(
  ctx: BetaToolsetCallContext,
  input: BetaComputerScreenshotInput
): Promise<BetaScreenshotResult> {
  return { data: await this.display.pngBase64(), mediaType: "image/png" };
}

protected override async cursor_position(
  ctx: BetaToolsetCallContext,
  input: BetaComputerCursorPositionInput
): Promise<BetaComputerCursorPositionResult> {
  const { x, y } = await this.display.cursor();
  return { x, y };
}
```

Here `this.display` is the engineer's own desktop wrapper. The `screenshot` method returns base64 PNG data with its `mediaType`, and `cursor_position` returns the pointer's `x` and `y`.